The credentials you used to set up customer-owned storage for the Enterprise Frontier Safeguards beta also authenticate a status lookup on one Amazon S3 bucket through the Admin API. With the Anthropic Python SDK, the lookup below prints `pending_configuration`, `available`, `active`, or `draining`:

```python
client = anthropic.Anthropic()

storage = client.beta.organization.external_storage.retrieve(
    "estrg_01SDCCSbTxrXDpWc1phhtcfK"
)

print(f"status: {storage.status.type}")
```

The printed value is the result's `status.type`, and the method that fetches the storage destination is `client.beta.organization.external_storage.retrieve`.